FINNY's Claude connector gives users access to the FINNY help center. They can search it and read complete help articles from within Claude, asking in plain language as they do for the connector's campaign and prospect-upload features. Two tools in the connector's list carry help-related names: `search_help_center` and `get_help_article`.